`inferenceCredentialHelper` configures a credential helper for Claude Desktop on 3P. The helper is an executable that prints a token, and the app sends that token as the bearer token on each inference request to Google Cloud's Agent Platform (formerly Vertex AI). It fits organizations that already have tooling able to obtain a bearer token that Agent Platform accepts. The executable must be present on every device. Whether Cloud Audit Logs show a per-user identity depends on what the helper obtains.